**`client.organization.workspaces.update` performs the CMEK attach step**

`client.organization.workspaces.update()` takes a workspace ID and an `external_key_id` argument, and with them attaches a customer-managed encryption key (CMEK) to a Claude Platform workspace through the Admin API. In the Python SDK:

```python
client = anthropic.Anthropic()

workspace = client.organization.workspaces.update(
    "<workspace-id>", external_key_id="ekey_<id>"
)

print(workspace.external_key_id)
```

The method returns the workspace object, whose `external_key_id` field shows which key is now attached. This update can't be undone, and if the key is deleted, Anthropic can't recover the data it protects.